**Q: I have to restart the runners behind our Claude Code self-hosted environment, and it's going to interrupt people. Is there some way to warn them inside the product itself?**

Yes, through a status message on the environment. Before the restart, have an Owner post it from the **Cloud environments** admin page at claude.ai/admin-settings/cloud-environments. Members then see the message at claude.ai/code in their sessions in that environment. If you aren't an Owner yourself, ask one to post it for you.

Plan for taking it down as well. The Owner should either set an expiry when posting or remove the message once the runners are back. Self-hosted environments are in public beta on Team and Enterprise plans.